**Avoiding a failed SSH server restart during a Cowork encryption update**

An SSH server will not start if it is given settings that it doesn't support. That risk arises when you update a server so that Cowork shell commands can keep connecting to it, which might be needed from January 4, 2027 if it offers only finite field Diffie-Hellman key exchange or DSA keys. After changing the settings and before the restart, run this command:

```text
sshd -t
```